With an eval in place, a Claude API project can pursue lower costs in two ways. If the aim is to test the levers that a cost review already ranked, the `/claude-api cost-optimize` workflow measures that shortlist against the eval. If the aim is a separate search for savings, the developer runs `/claude-api hillclimb` and sets its goal to "Cut cost per request".